**Q: I want a status board that displays our Zoom Rooms and never changes anything. Is there a view-only scope for rooms?**

Zoom's classic OAuth scope `room:read:admin` fits that use. It is described as "View all users' Zoom Rooms information", and every API associated with it is a Get or List operation. They cover Zoom Rooms and their profiles, settings, locations, devices and device profiles, along with Digital Signage content and playlists. Examples include List Zoom Rooms, Get Zoom Room profile, Get Zoom Room settings, List Zoom Room locations, List Zoom Room devices and Get Zoom Rooms virtual controller URL. The Zoom plugin for Claude (anthropics/knowledge-work-plugins) carries the complete list in its `oauth` skill's classic scopes reference.